**Worked example: rolling out the Microsoft 365 connector on a Claude Team plan**

Priya owns her company's Claude Team organization. Her colleagues want to search Outlook, Teams, SharePoint, and OneDrive from Claude, which is what the Microsoft 365 connector provides. It is offered on Team as well as on Free, Pro, Max, Ultra, and Enterprise.

She begins in Organization settings > Connectors with "+ Add," then "All available," finds Microsoft 365, and clicks "Add to your team." Only Team and Enterprise need this step. Users on the other four plans connect straight from Customize > Connectors, once the tenant has consented.

Marco, the Microsoft Entra Global Administrator, has a Claude account, so he consents inside the normal flow. He clicks "Connect," selects "Work or school account" when asked, authenticates, and accepts the permissions with the box checked for access on behalf of the whole organization. Everyone else in the tenant will authenticate without a consent prompt.

The rollout starts with one group. At entra.microsoft.com, Marco opens the M365 MCP Server for Claude enterprise application, sets Properties > "Assignment required?" to "Yes," and adds the group under Users and groups. He does the same for M365 MCP Client for Claude, because both components need the same authorized people.

Priya then asks about write tools, which let Claude send email and update files. They use additional Microsoft Graph scopes. Had the tenant consented before write tools or the Teams write tools launched, Marco would need to approve the updated permission set in the Enterprise Applications consent flow first. In either case, the tools must be enabled for the Claude organization.